**Getting HTTPS for a locally running Zoom App**

Zoom Apps need HTTPS, according to the Debugging Guide in the `zoom-apps-sdk` skill of the Zoom plugin for Claude. An app served from a local server therefore has to be reached through an HTTPS tunnel, which yields an address such as `https://xxxxx.ngrok.io` for the developer to copy. The tool that the guide requires for this is ngrok, and the command that opens the tunnel is:

```bash
ngrok http 3000
```